**The `// 0` jq fallback in Claude Code status line scripts**

`// 0` in a jq filter is a fallback for `null` values in the JSON session data that Claude Code sends to a status line script. Fields may be `null` before the first API response completes, which makes the status line show `--` or empty values. With the JSON stored in `input`:

```bash
input=$(cat)
echo "$input" | jq -r '.context_window.used_percentage // 0'
```

Restart Claude Code if values remain empty after multiple messages.